**Is one config enough for Claude Managed Agents?**

*I wrote up my agent's model, prompt and tools and assumed that was the entire setup. A colleague says I'm only half done. Is he right?*

He is. Claude Managed Agents takes two configurations from you, and you have drafted the first.

- The **agent config** covers tools, skills, model and system prompt. It is versioned and can be reused.
- The **environment config** describes the sandbox that the agent runs in. Several agents can use the same one.

What you are missing is the environment config. Once both exist, you can start a session, which is the name Managed Agents gives to a single run of the agent.